A subagent definition in Claude Code can name the model that a subagent, a helper running in its own context window, will use. Without one, the subagent runs on whatever model the main session is running on. Lydia Hallie's article "Maximizing the value of your Claude Code sessions" recommends that a noisy job handed off over and over get a definition of its own with this line, or with `sonnet` as the value:

```
model: haiku
```